**I've always had to remove every version before the Claude Skills API let me delete a Skill. That's still my safety net, isn't it?**

Only while you send the `skills-2025-10-02` beta header. With it, deleting an Agent Skill returns a 400 error as long as any version exists. Without it, `DELETE /v1/skills/{skill_id}` removes the Skill together with all of its versions, so add your own check if you counted on that refusal.

The rule for a Skill's last remaining version is reversed too. The beta allows you to delete it, which leaves a Skill with no versions. Without the header, deleting the only version returns a 400 error. Either upload a replacement version first, or delete the whole Skill.